**`page` and `next_page` on List Tunnels**

`page` and `next_page` handle pagination on `GET /v1/organizations/tunnels`, the deprecated Anthropic Admin API endpoint that lists MCP tunnels. The first request omits `page`. Each response carries `next_page`, an opaque cursor that the following request passes as `page`, and a `null` value means no results remain.

```bash
curl "https://api.anthropic.com/v1/organizations/tunnels?page=$NEXT_PAGE" \
    -H 'anthropic-version: 2026-10-21' \
    -H 'anthropic-beta: mcp-tunnels-2026-05-19' \
    -H "Authorization: Bearer $ANTHROPIC_API_KEY"
```

Here `$NEXT_PAGE` holds the previous response's cursor. The endpoint is superseded by `/v1/tunnels` on the Claude API and will be removed after a migration window.